A VP of Engineering has a budget meeting about an aging order system and asks what the written brief will cover.

In single-system mode, the code-modernization plugin's `modernize-assess` command has Claude write `analysis/$system/ASSESSMENT.md`, with `$system` standing for the system's name. The file has nine sections:

- **Executive Summary**: 3–4 sentences on what the system is, how big, how risky, and the headline recommendation
- **System Inventory**
- **Architecture at a Glance**: a domain table that refers to the diagram
- **Production Runtime Profile**, or "no telemetry available"
- **Technical Debt**: the top 10
- **Security Findings**: a CWE table
- **Documentation Gaps**: the top 5
- **Relative Scale**
- **Recommended Modernization Pattern**

The command's goal is a fact-grounded brief that someone in her role can take into that meeting. The Executive Summary gives her the short version.